**Passing documents and search results in Ruby, and the context beta of August 2025**

Returning a document inside a tool result became supported on 2025-09-10, in release 1.9.0 of the Anthropic Ruby SDK. Search results as content blocks were supported earlier: release 1.2.0 introduced them on 2025-07-18, and release 1.5.0 listed them again on 2025-08-08. Between those dates and September, release 1.6.0 on 2025-08-12 added a beta named `context-1m-2025-08-07`.